**Q: I just joined this team and have no idea whether Claude is hooked up to our GitHub in this Slack channel. How can I find out without tracking down whoever set it up?**

Ask Claude itself. Post this message in the Slack channel you're curious about:

```text
@Claude what can you access from this channel?
```

That question is how you check which connections Claude Tag has for the channel. If something you need is absent, an admin can add the missing connection to the channel. It's worth checking before you hand over a bug, because fixing bugs requires a code connection such as GitHub, which Claude uses for reading the repo and opening draft pull requests.